**Q: I maintain an MCP server on v1 of the TypeScript SDK, and I want clients to fetch data by address instead of calling a tool. What does that look like?**

You want a resource, which exposes data for URI-based access. The Node/TypeScript MCP server guide in the mcp-builder skill of Anthropic's anthropics/skills repository shows one. That guide covers v1 of `@modelcontextprotocol/sdk` and is meant only for projects already on v1; new servers should use the v2 guide. Its example passes `server.registerResource()` a config with a URI template, a name, a description and a MIME type, followed by an async handler that receives the URI:

```typescript
server.registerResource(
  {
    uri: "file://documents/{name}",
    name: "Document Resource",
    description: "Access documents by name",
    mimeType: "text/plain"
  },
  async (uri: string) => {
    // extract the parameter, load the document, return contents
  }
);
```